**Why AI readiness lags in life sciences**

The readiness gap in life sciences is the distance between companies' appetite for AI and how prepared they feel to adopt it. Anthropic's Enterprise AI Transformation Guide for Life Sciences treats the gap as unsurprising and offers four reasons for it.

The first is consequence. Patient safety and scientific integrity both rest on getting things right, and so the guide rates the stakes in life sciences as higher than almost anywhere else.

A second reason concerns data, which the guide describes as fragmented across three functions: discovery, development, and regulatory.

Regulation is the third. The guide names four frameworks that demand rigorous compliance: GxP, 21 CFR Part 11, FDA guidance, and the EU AI Act. It presents them as examples ("frameworks like"), not as a complete list.

The fourth reason lies with scientists themselves, who ask whether AI can meet the rigor their work requires. Anthropic does not dismiss this doubt. Its wording is that scientists "rightly question" the matter.

Anthropic follows this diagnosis with a method. The company says that, working alongside its customers, it has developed a proven approach to bringing AI to life sciences organizations, one "built for the realities of regulated science." The approach has three steps, taken in order: lay the foundation, launch a pilot, and scale impact. The description of the approach as proven is Anthropic's own.